An agency on Claude for Government can allow Claude Desktop data moves at three scopes. For the whole tenant, which is the agency's deployment, a tenant administrator makes the choice and has the option to lock it. For one organization, that organization's owner can make it. For a single directory group, both tenant administrators and organization owners can. The setting involved in each case is **Export and import between computers**, which is off by default.